**A migration check for requests at `xhigh` or `max` effort**

Before switching a model ID from Claude Opus 4.8 to `claude-opus-5`, search the code for requests that set effort to `xhigh` or `max` and also contain the following:

```
thinking: {"type": "disabled"}
```

From its launch on July 24, 2026, Claude Opus 5 rejected that combination with a 400 error. There are two fixes. Lowering effort to `high`, `medium` or `low` lets thinking stay off, while removing the setting restores the Claude Opus 5 default, in which the model thinks.